# Tool policy and Gmail attachment downloads in Claude Desktop

An organization that runs Claude Desktop on third-party inference can connect Google's Gmail MCP server through a `managedMcpServers` entry and control its tools with `toolPolicy` rules. Attachment downloads are a special case, because two tool names are involved.

The first name is `get_message`. The second is `download_gmail_attachment`, a tool that Claude Desktop itself adds to the managed Gmail server so that Claude can open and save email attachments. The added tool requires Claude Desktop 19.56994.0 or later.

A rule written for `get_message` also covers the download, even when the policy has no rule of its own for the download tool. When `download_gmail_attachment` does have a rule, Claude Desktop compares the two and applies whichever is stricter to the download. Two cases show the effect:

- With `get_message` blocked and `download_gmail_attachment` allowed, the download is blocked, since a permissive rule on the download tool can't loosen the `get_message` rule.
- With `get_message` allowed and `download_gmail_attachment` blocked, the download is blocked as well, since the download tool's rule is now the stricter one.

Allowlist policies need extra attention. Such a policy sets `"*"` to `"blocked"` and names each tool that Claude may use. Under it, the administrator has to allow `get_message` and `download_gmail_attachment` together. Naming only one of the pair isn't enough for Claude to download attachments.